**What's the recommended number of messages per prompt for batch moderation with Claude? I'd like a fixed figure for our config file.**

Expect to find that figure by experiment, because the optimal batch size depends on your specific needs. Batch moderation means placing multiple user messages in one Claude API prompt and asking which ones violate your unsafe categories. It involves a trade-off: larger batches can lower costs, but they might also lead to a slight decrease in quality.

Try several sizes on representative content, and compare cost against moderation metrics such as precision and recall. As the batch grows, check the `max_tokens` parameter as well, since you might need to increase it to fit longer responses. Batching is intended for situations where real-time moderation isn't necessary.